**Deleting the notes Claude keeps on a device**

To wipe the memory notes that Claude draws on in tasks, chats, and projects, and to leave memory off afterward, a Claude Desktop on third-party (3P) user opens **Settings > Your Claude**, switches off **Use memory in sessions**, and chooses **Reset memory** when asked. This needs Claude Desktop 7.37095.0 or later, with sessions running on the device. The deletion applies to that device and spares both `CLAUDE.md` and notes belonging to another organization.